A developer at a small tutoring company is building a desktop app in which students click one button to enter their lesson call, and she wants to know what order the steps go in. The partner-built Zoom plugin in Anthropic's knowledge-work-plugins GitHub repository has an example for this, the Join Meeting Pattern for the Electron Meeting SDK (software development kit). It lays out five steps:

1. Collect the meeting number, the display name and the passcode/credential strategy.
2. Ensure SDK auth has completed.
3. Call the join/start meeting API via the meeting service.
4. Wait for in-meeting callbacks.
5. Initialize the required controllers (audio, video, chat, share, participants).

For her app, this order puts collecting the student's details and authenticating ahead of the join call, and places controller setup last, after the callbacks arrive.